After an acquisition, a sales-email assistant is moving to the parent company's organization. It refreshes a date line in its standing prompt on every turn and has run for months without complaint, so the migration plan lists no code changes.

That quiet record is weak evidence. With Claude's preserved thinking, the prefix check tests whether the conversation before a replayed `thinking` block is unchanged, and changing `system` mid-conversation is an edit. When `prefix_mismatch_behavior` is unset, one result promises nothing about later requests, including those moved to a new organization or cloud account. An application whose edits went unnoticed can start returning 400s.

The plan needs one of two items. The team can fix the edit, leaving `system` as last sent in running conversations, or set `prefix_mismatch_behavior` explicitly to `"error"` or `"drop_block"`; the latter needs `adaptive` thinking.